**Decision Guide: SDK, cURL or the `ant` CLI for Claude Models on Google Cloud (Google managed)**

Google Cloud has two offerings for Claude. This guide covers the one that Google operates as part of Agent Platform, Claude Models on Google Cloud (Google managed), where the Anthropic SDK and cURL are the ways to call Claude.

**Rule out the `ant` CLI.** It has no support for the Google managed offering, so a workflow built on `ant` has to switch to one of the other two routes.

**Choose the Anthropic SDK to keep familiar request code.** A request on this platform closely resembles a Messages API request, differing mainly in how it names the model and how it carries the version. The SDK hides both differences. You supply `model` as usual and it is relocated to the URL, while `anthropic_version` is set to whichever API version the SDK uses with the Claude API.

**Choose cURL if you want to build the request yourself.** Three details then become your job:

- Target an Agent Platform endpoint URL whose suffix is `:rawPredict`, or `:streamRawPredict` when the response should stream.
- Keep `model` out of the request body, since the URL already says which model to call.
- Put `anthropic_version` inside the body and do not send it as a header. The two values to pick from are `vertex-2023-10-16` and the API version `2026-10-21`.

As an example of the last point, a cURL body that uses the dated API version contains the field `"anthropic_version": "2026-10-21"` alongside `max_tokens` and `messages`.